What does the internal tooling effort cost on the Claude API, apart from the rest of the organization's work? The figure becomes visible when that effort has a Claude Platform workspace of its own, because usage and costs can be tracked per workspace. A label like "Dev - Internal Tools" shows what the workspace is for, as "Production - Customer Chatbot" would for a live product. Creating a workspace for each project or product in this manner is project-based organization.